**Adding usage credits after Claude Tag stops**

Usage credits added in claude.ai don't restart stopped Claude Tag work on their own. When a turn in Slack has ended with "This request needs usage credits that aren't available", and an admin has enabled or purchased credits for the organization, someone still has to mention `@Claude` in the same thread to retry. The retry continues with the thread's conversation and context.